The AI Fluency for Builders final quiz on Claude Academy has a passing score of 80%. Any result at 80% or above counts as a pass, so reaching exactly 80% is enough, while a result below that mark does not pass. The threshold applies to the quiz's 8 questions, and meeting it adds the course's completion badge to the learner's account.